Suppose a developer runs an agent through Claude Managed Agents (beta) and never deletes anything afterward. The transcript stays, since it is kept until the developer removes it. Zero data retention (ZDR) eligibility does not extend to Managed Agents or to its webhooks, apart from self-hosted Managed Agents under Legacy ZDR. The object whose transcript persists in this way is the session, which Managed Agents treats as a stateful resource.